**Should I run bundle add or bundle update for Anthropic SDK tracing in Ruby?**

*I want OpenTelemetry spans from the Anthropic gem. Not sure which Bundler command applies to me.*

Check your `Gemfile`. If it doesn't list `anthropic` yet, add the Anthropic Ruby SDK:

```bash
bundle add anthropic
```

If `anthropic` is already listed, update the gem to get the latest version:

```bash
bundle update anthropic
```

Separately, an application that doesn't use the OpenTelemetry SDK yet needs it installed with a console exporter, the component that prints spans:

```bash
bundle add opentelemetry-sdk
```

So a Ruby project with neither gem runs the first and third commands, and one that has both gems in use runs only `bundle update anthropic`.